**Q: I edited the reviewer agent's file in the road trip planner and re-ran setup. Does the planner get the change, or do I have to update its roster by hand?**

Setup handles the roster for you. In Anthropic's road trip planner quickstart, re-running `./agents/setup.sh` after a full run applies edits to both agents from their files. An update to either agent is a new agent version, and new trips pick that version up. When the updated agent is the reviewer, the run also re-pins the planner's roster, which is the `multiagent` coordinator list that holds the reviewer's ID and version. To see the edited agent at work, start a new trip.